Hands-on practice in the Claude Academy course AI Fluency for Builders calls for an AI tool, and learners are advised to have one available. A builder who already works with some other AI assistant can keep using it, because the course works with any of them. The examples shown in the lessons use Claude.ai.